Finding the key themes in a team's discussions, pulling channel activity together and drawing insights from live conversations are tasks that one claude.com marketplace listing promises without users having to leave their workflow. It also covers drafting structured updates inside the team's collaboration environment and analyzing what has been discussed. These claims come from the listing for the Slack plugin, which connects Claude Cowork to Slack.